**Post-incident review: a resumed Claude app eval that lost work and skipped cases**

*Scenario.* A team's eval runner for its Claude-powered app crashed partway through a pass. After two rounds of fixes, three defects had come to light. Here `(case, rep)` means one test case and one repetition of it.

*Defect 1: finished cases vanished.* The runner held all rows in memory and wrote them at the end, so the crash discarded everything. The fix was to write each row to `results.jsonl` as soon as its case completed.

*Defect 2: duplicate rows after restart.* The restarted runner repeated work that was already on disk and produced a second row for the same rep, with a score from one call and a transcript from another. Resume was made idempotent at the `(case, rep)` key, so a restart skips exactly the keys already written and nothing else.

*Defect 3: some cases were never retried.* Serving errors had been saved to `results.jsonl` as ordinary rows. With resume now keyed correctly, those rows marked the cases as done. Harness failures were moved to an errors sidecar, which leaves the slot empty so that resume runs the case again. The sidecar is append-only across resumes, with one line per failed attempt, and a later success in `results.jsonl` supersedes the error lines for that key.

*Follow-up.* During diagnosis, the serving errors were indistinguishable from wrong answers, because both showed as zeros. Every failed attempt now has a failure class: refusal, harness-or-serving error, timeout or genuine failure. Graded outcomes such as refusals remain in `results.jsonl`, with the class in `grade` or the row's `meta`.